**A Claude option for organizations subject to HIPAA**

Hospitals, clinics, physicians, and other healthcare providers share one Claude offering with health plans, insurers, and healthcare data processors. The same offering serves business associates that handle protected health information (PHI) for covered entities, as well as other entities that HIPAA regulates. Anthropic designed HIPAA-ready Claude Enterprise for these covered entities and business associates, and it is offered only on Enterprise plans.